Diego, a backend developer at a veterinary clinic chain, has finished checking the token Claude sends to his OAuth server. He now needs to know what to send back so that Claude can call the appointments API.

For a Claude Tag authorization server connection, granting access means returning `200` with a JSON body:

```json
{
  "access_token": "<access token>",
  "token_type": "Bearer",
  "expires_in": 3600
}
```

`access_token` is the token his server issues for the agent. `token_type` is `Bearer`; it's compared without regard to case, so `bearer` also works, and it may be omitted. `expires_in` is the lifetime in seconds. Diego should include it, because Claude caches the access token only when `expires_in` is between 5 minutes and 1 day, inclusive, and otherwise exchanges a new token on every request.